A freelance brand designer has built slide layouts for a client, whose staff now want to make decks from Claude. She asks whether Claude would have any means of reading the existing decks, layouts and media, since new work ought to draw on them.

The Pitch plugin in the Claude marketplace lists six tools for retrieving such material. Presentations are covered by `get-presentation` and `get-presentation-slides`. Templates are covered by `get-template`, `get-template-slides-html` and `list-templates`. Media has `get-media`. These sit alongside two claims in Pitch's listing that bear on her question: Pitch creates whatever a user describes in the style of the user's template, and users can search their decks and reuse their content.